**Wiping everything before a fresh agent run**

Starting over means clearing state held in GitHub and in AWS. On the GitHub side, the local and remote `agent-runtime` branch is removed and every open issue labeled `agent-building` is closed. On the AWS side, three SSM parameters are deleted (`/claude-code/current-issue`, `/claude-code/session-id` and `/claude-code/infra/deploy-state`), the S3 buckets for screenshots and previews are emptied, and CloudFront caches are invalidated. In `anthropics/riv2025-long-horizon-coding-agent-demo`, the unmaintained AWS re:Invent 2025 demo, a single command performs all of this:

```bash
make reset
```